**Reference card: Claude Tag Bundle repositories through the API**

*What it manages.* A Claude Tag Bundle can give Claude access to GitHub repositories wherever the Bundle is attached in Slack. Each Bundle has a write access list (`repositories`) and a read-only list (`read_only_repositories`). Write access includes reading.

*Who can use it.* The Claude Tag API is in beta (beta header `experimental-claude-tag-2026-10-21`) and is available only to Claude Enterprise organizations. Those organizations get and update the lists programmatically through the Bundle repositories endpoints.

*Credentials.* Calls use an Enterprise Admin API key in `ANTHROPIC_API_KEY`. Reading needs the `read:claude_tag` scope, and changing needs `write:claude_tag`.

*Python SDK calls.* `client.beta.organization.claude_tag.bundles.repositories.retrieve` takes the Bundle's `capp_` ID and returns both lists. The `update` method on the same resource replaces each list that it is sent and keeps the other.

*Four limits to plan around.*

| Limit | Consequence |
|---|---|
| The lists aren't a full audit | A Bundle can hold access that appears in neither list. |
| The lists can't be locked | People can edit them in claude.ai, and the later change wins. |
| Some organizations can't add repositories | This applies to organizations with restricted changes. |
| Some Bundles change only in claude.ai | Their edits are made there, not through the API. |

*Restricted changes.* The group of organizations with restricted changes includes those that store data outside the US. For them, adding a repository to a Bundle isn't possible.